The `sk-ant-admin01-...` prefix marks a Console Admin API key. When such a key is created on the Claude Console's Admin keys page, it can't hold `read:compliance_user_data`, so Claude Compliance API calls for user data such as chats or files return a 403 `permission_error`. Use a Compliance Access Key (`sk-ant-api01-...`) created in claude.ai with that scope selected. An integration that needs only the Activity Feed can keep the Admin API key and call `GET /v1/compliance/activities`, provided the key was created while the Compliance API was enabled.